**Three problems scientists meet with AI, and a course that covers them**

How can a scientist get analysis help while keeping sensitive data unshared? What kind of request produces an answer that shows its code, assumptions and sources so that it can be verified? When an entire workflow is delegated, how does one test whether the output deserves trust? These three questions match the learning goals of AI Fluency for Scientists (beta), a course offered on Claude Academy.